**Q: Our internal server uses a private CA, and its chain depends on a cross-certificate in the system store. That certificate and another one certify each other. Does Claude Code keep them?**

By default it doesn't. Claude Code drops cross-certificates from the system store when they certify each other in a loop. If your server's private CA needs one of those certificates, set the environment variable `CLAUDE_CODE_DISABLE_LOOPED_CROSS_CERT_DROP` to `1`, and Claude Code stops dropping them:

```bash
export CLAUDE_CODE_DISABLE_LOOPED_CROSS_CERT_DROP=1
claude
```

Check your version first, because this variable requires Claude Code v2.1.316 or later.